**Q: If I run `docker compose run --rm setup` twice for my Claude Platform MCP tunnel, do I end up with duplicate tunnels and certificates?**

A plain re-run is safe. The `setup init` command is idempotent over the `data/` directory: it picks up the tunnel ID and certificate authority (CA) saved there and never makes a second tunnel.

Two situations do produce a newly generated and registered CA: `data/` is empty, or `TUNNEL_ID` has changed. The limit of two active certificates then comes into play. If both slots are taken, revoke one in the Claude Console before you run setup. This behavior belongs to the programmatic-access Docker Compose deployment of MCP tunnels, which are in research preview.